**Checking for Claude Desktop updates on releases.claude.com**

To have Claude Desktop look for updates on releases.claude.com, administrators use a boolean setting that release v1.26832.0 added on 2026-08-06. A JSON configuration, delivered from a local file or a bootstrap server, places it in the `autoUpdate` object as `viaUpdatesHost`. For MDM deployment through a plist or the registry, the key is called `updateViaUpdatesHost`.

```json
{
  "autoUpdate": {
    "viaUpdatesHost": true
  }
}
```